**Q: How do I tell whether a run finished, hit the turn limit, or got cancelled? Python Agent SDK.**

Read `ResultMessage.terminal_reason`. Version 0.2.126 of the Claude Agent SDK for Python added this field to report why the query loop ended, mirroring `SDKResultMessage.terminal_reason` in the TypeScript SDK. Its values include `"completed"`, `"max_turns"`, `"aborted_streaming"` and `"aborted_tools"`, and that list is not exhaustive.

Either of the two aborted values means the turn was cancelled via `ClaudeSDKClient.interrupt()`:

```python
from claude_agent_sdk import ResultMessage

def was_interrupted(message: ResultMessage) -> bool:
    return message.terminal_reason in ("aborted_streaming", "aborted_tools")
```

Check both values, since testing only one would miss some interrupted turns.